Grace leads a TypeScript team whose developers often forget to run tests while Claude Code changes files. She wants the project itself to start the tests after each change, without making Claude wait.

An async `PostToolUse` hook in Claude Code covers this. She saves the test script to `.claude/hooks/run-tests-async.sh`, makes it executable with `chmod +x`, and registers it in `.claude/settings.json` in the project root:

```json
{
  "hooks": {
    "PostToolUse": [
      {
        "matcher": "Write|Edit",
        "hooks": [
          {
            "type": "command",
            "command": "${CLAUDE_PROJECT_DIR}/.claude/hooks/run-tests-async.sh",
            "args": [],
            "async": true
          }
        ]
      }
    ]
  }
}
```

The matcher `Write|Edit` selects those two tools, and `"async": true` lets Claude keep working while the tests run in the background. The hook can report results to Claude when the tests finish, but as an async hook it can't block the edit.